**Am I right that the Claude API has a dedicated endpoint for seeing who belongs to an RBAC group?**

That's correct. Among the Claude API's beta organization endpoints, this request lists the members of an RBAC Group:

```
GET /v1/organizations/rbac_groups/{rbac_group_id}/members
```

Replace `{rbac_group_id}` with the ID of the group you want to inspect. The request is distinct from `GET /v1/organizations/rbac_groups/{rbac_group_id}`, which retrieves the group by ID, and from `GET /v1/organizations/rbac_groups`, which lists the groups in the Claude Enterprise tenant. The same `/members` path accepts POST as well, and in that case it adds a User to the group.